Reviewing a colleague's meeting material, a senior partner asks how sure the team is about a beneficiary listed for one IRA. The answer depends on how many systems reported it. The estate-and-tax-brief skill in Anthropic's Claude for Financial Advisors plugin draws the line this way: two systems agreeing about an account is a cross-check, but one system standing in for another is not. The systems in question are the custodian, the portfolio platform and the alts platform. Where only one of them reported, the skill tells Claude to put that system's name beside the value in the account's **Actual titling / beneficiary** cell and not to present the value as confirmed. If only Orion Connect supplied the IRA's beneficiary, the partner sees the name with Orion Connect next to it.